Next quarter, a firewall vendor's developer plans two changes to a log-explanation assistant: switching to a different Claude model, and joining Anthropic's program for security work. The workspace has an older no-retention arrangement, and the schedule treats both changes as simple edits.

That arrangement is Legacy ZDR (Zero Data Retention), and each change can depend on an approval. If the new model is one that requires data retention, the workspace can use it only when Anthropic has authorized the organization to use that model under Legacy ZDR. Without the authorization, requests to the model fail. The Cyber Verification Program has its own condition: with Legacy ZDR, the organization needs a data retention exemption that covers the program. The developer should confirm both before scheduling. Enterprise Frontier Safeguards (EFS), in beta, is the alternative for the model, and it supports the program on some platforms.